`UserMessageParam|AssistantMessageParam|SystemMessageParam` is the type to declare where PHP code used to name `MessageParam`, in the Claude API PHP SDK for API version `2026-10-21`:

```php
function send(UserMessageParam|AssistantMessageParam|SystemMessageParam $message): void {}
```

Leaving `MessageParam` in a parameter or return type produces a `TypeError`, and `instanceof MessageParam` is false. `MessageParam::fromArray()` and `(new MessageParam())->withContent()` fail with "Call to undefined method". Call them on a role class, which sets `role` itself.